Marisol maintains an internal tool for a publishing house and has noticed that her Claude API call for the organization's settings returns fewer fields than a teammate's call to the same URL. The two requests differ only in their headers.

The Get Compliance Settings endpoint, `GET /v1/organizations/compliance_settings`, accepts two optional headers. `anthropic-version` is a string. `anthropic-beta` is an array of `AnthropicBeta` values, and sending `efs-2026-10-01` in it turns on the endpoint's beta features: additional parameters, accepted values and response fields.

```bash
curl https://api.anthropic.com/v1/organizations/compliance_settings \
    -H 'anthropic-version: 2026-10-21' \
    -H 'anthropic-beta: efs-2026-10-01' \
    -H "Authorization: Bearer $ANTHROPIC_API_KEY"
```

The response field `access_transparency` depends on this header. It shows whether Access Transparency is on for the organization, and it appears only when the header is sent and Access Transparency is available to the organization.